**Q: So say we've got no Economic Buyer mapped on a deal. How does Claude decide that's a hole, and who does it suggest I go after?**

In its buying-committee workflow, the Common Room account-research skill tells Claude to name gaps against the roles the deal needs. Those needed roles come from the company context (what your company sells and who it sells to), or Claude asks you. It is also told to flag a champion who has left the company.

For each gap, Claude searches Prospector contacts at the account's domain, filtered by title and seniority. You get two or three candidates per gap, each shown with their title and why they fit.